**Decision guide: four questions behind bunq's adoption of Claude**

Anthropic's customer story about the European neobank bunq describes how the bank picked a model for its support automation. The account can be read as four questions, each with the answer bunq reported. The story names Claude but gives no model version.

**1. Can the model plan?** bunq's support scenarios require complex planning over several steps. Extensive A/B testing showed the bank that Claude consistently excelled at this, working through multi-step problems with the precision its agentic workflows required. "When we benchmarked the best models, Claude came out on top," said bunq's Machine Learning Engineering Lead.

**2. Is the output exact enough for automation?** One formatting error in JSON, a structured data format, could break entire workflows at bunq. The bank was looking for sophisticated reasoning and precise structured output in the same model, and it uses Claude to generate error-free JSON for backend automations.

**3. How long does integration take?** For bunq it took just days. The bank runs an in-house LLM router, a system that manages different models, providers and configurations. "Our internal benchmarks and LLM router made it easy to test and integrate quickly," the team noted. It also said the Anthropic team supported it "from optimizing prompts to scaling up capacity."

**4. Do the provider's priorities fit the bank's?** bunq's team said that Anthropic's focus on trust, safety and reasoning aligns with bunq's mission, which is to make life easy without ever compromising security. The team described itself as "just scratching the surface of what AI can do for banking."